**Briefing: the standing of a protocol drafted with the clinical-trial-protocol-skill**

*Subject.* The clinical-trial-protocol-skill, part of Anthropic's anthropics/life-sciences repository on GitHub, generates clinical trial protocols for medical devices or drugs. Its disclaimer sets limits on how that output may be treated.

*What the output is.* By the skill's own description, it provides a preliminary clinical study protocol based on NIH/FDA guidelines and similar trials.

*What the output is not.* The disclaimer names five things that the protocol does not constitute: an official FDA or IRB determination or approval; medical, legal or regulatory advice; a substitute for professional biostatistician review; a substitute for an FDA Pre-Submission meeting; and a guarantee of regulatory or clinical success.

*What is required first.* The skill lists these items as required before proceeding with a clinical study:

- Biostatistician review and sample size validation
- An FDA Pre-Submission meeting, which is a Q-Submission for devices and a Pre-IND for drugs
- IRB review and approval
- Engagement of clinical experts and regulatory consultants
- Legal review of the protocol and informed consent
- Site investigator review and input
- Sponsor completion of all [TBD] items in the protocol

*What is recommended.* Under the heading "PROFESSIONAL CONSULTATION STRONGLY RECOMMENDED", the skill describes clinical trial protocols as complex, high-stakes documents that need expertise across multiple disciplines. It calls consultation with clinical trial experts, biostatisticians and regulatory affairs specialists essential before clinical study planning proceeds.